A meeting-notes copilot on Claude Opus 5.5 prepares summaries of older discussion in the background while users keep chatting, and it retains the latest turns verbatim. Swapping the home-made summary into the history costs the reasoning in those turns.

Opus 5.5 has preserved thinking, where the Claude API rejects or drops `thinking` blocks if anything sent before them has been edited. Append-only integrations, which change nothing already sent, avoid this. The beta `compact-2026-09-04`, on-demand compaction, provides an append-only form for both patterns this product uses: background compaction and keep-tail compaction.

The beta is offered only on certain models and platforms, so the developer checks availability first; the Compaction and preserved thinking page names them. Where it is available, she treats it as one more scheme to measure against her current approach.